Audio control in a web video session involves two pairs of actions: starting or stopping audio, and muting or unmuting it. The Zoom Video SDK for Web gives each action an awaited method on the media stream obtained after joining. Muting and unmuting map to `stream.muteAudio()` and `stream.unmuteAudio()`, whereas starting and stopping map to `stream.startAudio()` and `stream.stopAudio()`.

```javascript
await client.join(topic, signature, userName, password);
const stream = client.getMediaStream();
await stream.startAudio();
await stream.muteAudio();
await stream.unmuteAudio();
await stream.stopAudio();
```